`error.details.error_code` is the field that identifies a spend cap response on the Claude Messages API. When an HTTP 429 results from reaching the tier's monthly spend cap, the field holds `enforced_spend_limit_reached`, which separates it from an ordinary rate limit error. The message gives the date and time at which access returns.

```json
{
  "type": "error",
  "error": {
    "type": "rate_limit_error",
    "message": "You have reached your API usage limits: your organization has crossed its monthly API usage threshold, set based on your organization's API tier. You will regain access on 2026-09-01 at 00:00 UTC.",
    "details": { "error_code": "enforced_spend_limit_reached" }
  },
  "request_id": "req_018EeWyXxfu5pfWkrYcMdjWG"
}
```